**Q: I'm new to connectors and saw something called Open Targets in the Claude marketplace. What is it for?**

Open Targets is a connector for Claude, and its marketplace listing describes it as a "Drug target discovery and prioritisation platform." The listing calls it an MCP, and says that it supplies a purpose-built interface along with instructions for reaching the data and analyses held in the Open Targets Platform and for interpreting them. Two jobs are named there: access and interpretation. The connector and the platform are distinct things, since the Open Targets Platform holds the data and analyses while the MCP is the interface to them. The listing page has an "Add to Claude" link.